A homebrewing app uses Claude to scale beer recipes to different batch sizes. Its author finished an eval with the claude-api skill and has started writing a small script to turn the scores into a web page.

The skill already ships Node report builders for this. One is run on the flow directory, the folder under `.claude/hillclimb/` that holds the eval's results:

```bash
R="<base directory>/shared/evals/report"
B="$R/build-report.mjs"; [ -f "$B" ] || B="$R/build-report-lite.mjs"
node "$B" .claude/hillclimb/<flow>/
```

The first line points at the builders, with `<base directory>` replaced by the "Base directory for this skill" value shown when the skill loaded. The second line picks the full builder, `build-report.mjs`, and switches to `build-report-lite.mjs` when the full one is absent. The last line builds the report, which he then opens at `.claude/hillclimb/<flow>/report.html` and checks before sharing.